An invoicing tool for freelancers needs help with arithmetic-heavy questions, and its developer wants Claude to reason through the numbers and show that reasoning. He knows how to send a plain message with the Anthropic PHP SDK but not where the reasoning option belongs.

It goes in the `thinking:` named argument of `$client->messages->create()`. Setting `'type' => 'adaptive'` selects adaptive thinking, the extended thinking mode in which Claude decides when and how much to think, recommended for Claude 4.6 and later models. Adding `'display' => 'summarized'` asks for readable thinking text. A complete call to Claude Opus 5.6 looks like this:

```php
$message = $client->messages->create(
    model: 'claude-opus-5-6',
    maxTokens: 16000,
    thinking: ['type' => 'adaptive', 'display' => 'summarized'],
    messages: [
        ['role' => 'user', 'content' => 'Solve: 27 * 453'],
    ],
);
```

The `thinking:` value is an ordinary PHP array placed beside `model:`, `maxTokens:` and `messages:`.